**Default tools in the Claude Small Business plugin**

The Small Business plugin for Claude (Pro, Max, Ultra, Team and Enterprise plans) bundles skills, each a set of instructions for one task, with the connectors they read from. The tools listed for a skill are only its defaults. While customizing the plugin, a user can point any skill at what the business actually runs, such as a different payment processor, accounting tool or CRM. The skill then reads from those tools instead of the listed ones.